Priya runs platform operations at a logistics firm. Her script updated a Claude API workspace at the same moment a colleague was editing it, and the call failed. She wants to know whether her setting was applied.

The response carried HTTP status 409 with the error code `workspace_changed_concurrently`, one of the errors in the Claude API's beta organization Workspaces endpoints. It means a different request modified the Workspace, so Priya's request did not touch the setting named in `field`. That setting stays as it is.

The error's `details` object has the type `BetaWorkspaceChangedConcurrentlyErrorDetails`. It holds `error_code` and `field`, where `field` names the request field whose change was refused. The listed value is `"inference_data_privacy.human_review"`, though other values may be returned. Priya reads `field` to learn exactly which of her changes did not go through.